`webhook-demo.md`, the file that defines the webhook-demo agent for the self-hosted sandboxes quickstart in anthropics/claude-quickstarts, is also the place where that agent is changed. A user can edit the frontmatter (the agent's configuration) or the text below it (the system prompt), and then run the `ant` CLI command again from the `webhook-demo` directory:

```sh
ant apply .
```

The repeated run publishes a new version of the same agent, because `claude-lock.json` remembers which resources the files became.